The Security posture allowlist rule, a SIEM (security information and event management) rule that alerts when someone outside your list changes an attestation, can be tested with a real change. Choose someone who can attest and is not on the list. Have that person attest to a control that has no attestation and whose result no one relies on, then clear it. Until cleared, the attestation can change that control's result. Both activities can take a while to reach the Compliance API Activity Feed.